**Warn customers before retiring a Linked billing app**

Notifying customers is the developer's job when a Linked billing app (Claude Platform OAuth, beta) is removed, since Anthropic sends no email and every link ends irreversibly. With the notice sent, open the OAuth apps page in the Claude Console and choose **Delete** from the app's row menu. Alternatively, go to the **Settings** tab, save or discard pending edits, and under **Danger zone** click **Delete app**, then confirm with the button of the same name.